One developer exports `ANTHROPIC_API_KEY`, a colleague sets `ANTHROPIC_AUTH_TOKEN`, and a third has signed in with `ant auth login` and keeps the resulting profile. All three can run the same Go code against Claude Managed Agents, because the Anthropic Go SDK resolves credentials from any of these environment sources. The constructor that behaves this way is `anthropic.NewClient()` called with no options:

```go
client := anthropic.NewClient()
ctx := context.Background()
```